When a second question depends on the answer to the first, the agent needs conversation memory, which the stateless `query()` function does not offer. In the Claude Agent SDK for Python, the history is kept by a client object that sends several queries in sequence:

```python
from claude_agent_sdk import ClaudeAgentOptions, ClaudeSDKClient

async with ClaudeSDKClient(
    options=ClaudeAgentOptions(model="claude-opus-5-5", allowed_tools=["WebSearch"])
) as agent:
    await agent.query("What are the top AI startups?")
    async for msg in agent.receive_response():
        print(msg)
    await agent.query("How are they funded?")
    async for msg in agent.receive_response():
        print(msg)
```

That client is `ClaudeSDKClient`.